**The permission prompt count in Claude Code 2.1.286**

The permission prompt in Claude Code, which appears when a permission request needs your answer, gained a count in version 2.1.286 (September 30, 2026). When several permission requests stacked up, the prompt displayed a label such as "2 of 5", giving the position of the request on screen and the total number in the stack.